In some Claude Platform organizations, picking a workspace on the Data retention page isn't enough to reveal the **Encryption key** setting used to attach a customer-managed encryption key (CMEK). Selecting **Standard data retention** brings it up. Clicking **Save** is then followed by data retention terms, which need a click on **Accept**. This variation applies to organizations with legacy zero data retention, abbreviated Legacy ZDR.